**When the proxy substitutes a token for the session's credential**

A Claude Code session may hold a credential that works only through its self-hosted Agent Proxy. For such a credential the proxy keeps an Anthropic token, meaning one the Anthropic API accepts directly, and sends Anthropic that token in its place. Otherwise the session's credential itself is what Anthropic receives. Either one travels in the proxy's checks, the descriptions of requests sent before forwarding.